**A `503` from parallel access changes on one plugin**

Firing several calls to `POST /v1/organizations/plugins/{plugin_id}/installation_settings/{target}` in parallel for the same plugin can leave some of them unanswered by success in the Plugins API for Claude Enterprise. Queue the calls so that each finishes before the next begins. When a collision does happen, wait a second or two and resend the affected write. You can recognize it by a `503` status that comes with `x-should-retry: true`.